After a suspect tunnel stack has been halted, its token and domain still need attention, and so do the clients that point at its servers. The clients come first for Claude Platform MCP tunnels (research preview): Managed Agent sessions lose the affected upstream MCP servers, and Messages API requests stop listing those servers' URLs under `mcp_servers`. The token must then be invalidated and the domain detached. A single operation does both, namely archiving the tunnel, which is available through the API and in the Claude Console's **MCP tunnels** list.